**Matching streamed output to the command that produced it**

To pair sandbox output with its command in a streamed Claude API response, remember the ID seen when the call begins. A `content_block_start` at index 1 introduces the call, `content_block_delta` events supply input like `{"command": "python analyze.py"}`, and a pause follows while it runs. At index 2, another `content_block_start` repeats the ID as `tool_use_id` and carries `stdout`, `stderr`, `return_code` and `content`. That closing block of the code execution tool's Bash call is `bash_code_execution_tool_result`. The ID first appears here:

```sse
event: content_block_start
data: {"type": "content_block_start", "index": 1, "content_block": {"type": "server_tool_use", "id": "srvtoolu_xyz789", "name": "bash_code_execution"}}
```